Custom roles on Claude Enterprise plans work alongside groups, and the typical setup has three steps. First, create the custom roles, each a set of permissions for features. Second, assign those roles to groups. Third, set the members' roles to "Custom." Once that is done, each member's access is governed entirely by the custom roles assigned to the groups they belong to.